**Q: Our two authorization servers have different token endpoints, so I figured they could use the same Issuer URL in Claude Tag. Why does the dialog object?**

Different endpoints aren't enough. Two authorization servers connected through Claude Tag's **Federated agent access** can't share an audience, the address a token names as its recipient, because a token minted for one would be valid at the other.

The **Connect an authorization server** dialog shows "That address is already a connected authorization server's audience. Enter this server's own issuer URL." when your **Issuer URL** value is already another connected server's audience or token endpoint. If **Issuer URL** is empty, the dialog checks your token endpoint the same way. Enter the issuer identifier this particular server publishes.